Injection, cross-site scripting (XSS), server-side request forgery (SSRF), hardcoded secrets, and 25+ other vulnerability classes are what one Claude plugin says its agentic commit reviewer catches. That reviewer is one of three parts described in the plugin's marketplace listing; the other two are an LLM-powered diff review on Stop and pattern-based warnings raised on edits. The plugin that combines them is Security Guidance.